Someone who wants to handle IT service requests, incidents and assets from inside Claude can find a plugin for that work in the Claude marketplace on claude.com. Four kinds of work appear in its tagline, which reads "Manage tickets, assets, changes, and IT requests." The plugin behind that line is Freshservice.